**Averaging scores inside `run_test_case`**

`run_test_case` is the Python function in a Claude prompt evaluation where the model grader score and the syntax grader score can be merged. A simple approach averages them. In the lines below, `grade_by_model` is the evaluation's model grader, whose result holds a `"score"` value, and `grade_syntax` is its code grader, which returns 10 for output that parses and 0 otherwise. Their argument orders differ.

```python
model_grade = grade_by_model(test_case, output)
model_score = model_grade["score"]
syntax_score = grade_syntax(output, test_case)

score = (model_score + syntax_score) / 2
```